A listener in a voice application built on Claude hears nothing when the model issues a tool call, since a tool call is not speech, so the wait ends only at the first text. A reader of a streaming chat is similarly waiting for the response to begin appearing. For both kinds of application, the `/claude-api latency-optimize` workflow assumes by default that the metric to improve is time to first visible output (TTFT), timed to the first text in the voice case.